**A conversation: "Should I just wipe it?"**

Two developers are looking at a self-hosted Claude Managed Agents server that runs on the development Docker Compose stack.

**Omar:** The readiness check says `not_ready`. I'm tempted to wipe everything.

**Lena:** Read the answer first. It lists checks such as `upstream` and `database`, and the one in the state `failed` is your problem.

**Omar:** It's `upstream`.

**Lena:** Then the Claude API rejected your Claude API key. Correct `ANTHROPIC_API_KEY` in `.env` and run `docker compose up -d`.

**Omar:** I did, and nothing changed.

**Lena:** Does your shell define `ANTHROPIC_API_KEY` too? Compose prefers the shell's value, so run `unset ANTHROPIC_API_KEY` and try again.

**Omar:** Now it stays `degraded`, and every turn fails.

**Lena:** That's your `ant` CLI terminal, where `ANTHROPIC_BASE_URL` is `http://127.0.0.1:8400`. Started from there, the server calls itself rather than the Claude API. Run `docker compose up -d` in a terminal where that variable isn't set. If it still fails, `docker compose logs -f cma-server` shows why.

**Omar:** Fixed. What would the wipe have looked like?

**Lena:** Two commands, for the database and then the session volumes. Your agents, sessions and their files would be gone permanently.

```bash
docker compose down --remove-orphans -v
docker volume rm $(docker volume ls -q --filter label=cma-server.project=cma-server)
```

**Omar:** I set my own Compose project name.

**Lena:** Then you would export it as `COMPOSE_PROJECT_NAME` and put it after `project=` in place of `cma-server`. Otherwise those commands can destroy another stack's data.